Before reusing an Azure key for a birdwatching field-guide assistant on Claude Platform, a cautious developer asks what the preparation command changes besides adding one label. The key currently carries `project=fieldguide`, which her inventory report reads.

Preparing an existing Azure Key Vault key as a customer-managed encryption key (CMEK) for Claude uses `az keyvault key set-attributes`, and it alters two things. First, `--ops wrapKey unwrapKey` narrows the key to wrapping and unwrapping only. Second, `--tags` does not append: it replaces the tags on the key's current version. To keep `project=fieldguide`, she lists it as `name=value` next to the organization tag that verification requires:

```bash
az keyvault key set-attributes \
  --vault-name <your-vault-name> \
  --name <your-key-name> \
  --ops wrapKey unwrapKey \
  --tags project=fieldguide anthropic-org-<ORGANIZATION_UUID>=true
```

`<ORGANIZATION_UUID>` is her Anthropic organization ID in lowercase. Any tag left off that line is gone from the current version afterward.